Kwame operates the machines that host his company's Claude Code sessions. During maintenance, a session moves from one machine to another while a tool call is still in progress. He wants to know whether Claude will have any record of the half-finished step.

Claude Code 2.1.309 improved this for the self-hosted runner. When a session moves to a new runner, Claude now sees the tool call that was interrupted, and the call is marked as outcome unknown.

The marking does not report success or failure. It records that the call's result is not known. In Kwame's case, the session on the new runner shows Claude the interrupted call with that label. The changelog lists the item as a self-hosted runner improvement for sessions that move to a new runner.